**How the long-running pattern routes requests (Claude Agent SDK)**

In the long-running session pattern, where persistent containers host the Claude Agent SDK for ongoing work, the container exposes an HTTP or WebSocket endpoint. Every active session is mapped to a long-lived query and to the `claude` CLI subprocess behind that query. That subprocess is the separate process which the SDK spawns and talks to over stdio. Your application answers client requests on the exposed port and calls the SDK internally.